Letting the agent in Anthropic's computer-use-best-practices demo operate a Mac application means it takes over the real mouse and keyboard, which is why the `first-run` skill has Claude repeat that warning to new users. Two macOS permissions must be granted first: Screen Recording and Accessibility. The README in the claude-quickstarts repository adds that running outside a virtual machine is strongly discouraged. With those conditions understood, this command exercises the desktop tool:

```bash
python -m computer_use "open TextEdit and type hello world"
```